# How to act on the last screen of a Claude Desktop on 3P export

When Claude Desktop on third-party (3P) finishes exporting your data to a zip file, its last screen can list items that were left out. Read the list before you carry the file to the new device.

## If it lists items that you need

Check these three causes, then export again:

- **Open files on Windows.** The export can leave out a file that another program has open. Close other programs.
- **An old version.** Versions before 6.6395.0 have a 100 MB limit on some files. Update the old device. An export from one of those versions can lack the attached files or output files of a chat or task, and a new export is how you get them.
- **A short date range.** If a design or slide deck is listed and you chose **Last 30 days** or **Last 90 days**, choose **Everything**.

If the items are still listed afterward, ask your administrator to copy your data to the new device.

## If it lists Code sessions resumed from an SSH host

Each such session continues a conversation that you selected with `/resume`. An export doesn't move these sessions. Their conversations are saved on the SSH host, so you continue them on the new device by resuming the session saved on the host. Your other sessions on an SSH host don't move either.

## If it lists other items and a project's folder has symbolic links

Symbolic links are never part of an export. Find the files that the links point to and copy them onto the new device yourself.